**I'm on main with some uncommitted edits. If I run `/commit-push-pr` from the commit-commands plugin, it'll just commit straight to main, right?**

No. The first instruction that `/commit-push-pr` gives Claude is to create a new branch if the repository is currently on main, so the commit is meant to land on that new branch. Working from the current changes, the command in Anthropic's commit-commands plugin lays out four steps in order:

1. Create a new branch if on main.
2. Create a single commit with an appropriate message.
3. Push the branch to origin.
4. Create a pull request using `gh pr create`.

Branch creation is the only conditional step. The commit, the push to origin and the pull request are requested whichever branch you start from, and your edits go into one commit rather than several.